**Will Anthropic scan the skills on an MCP server?**

The answer depends on how the server reaches Claude. If it's a directory connector, Anthropic scans the skills it serves over MCP. If it's a custom connector, the deciding factor is the organization: an Enterprise organization with security scanning turned on gets its custom connectors' skills scanned. In either of those two situations, the server's skills count as scanned skills, and the developer has to keep them within the limits on scanned skills.